**How to cancel and list Message Batches with the Claude Go SDK**

The Message Batches API processes Claude Messages API requests asynchronously at 50% of standard prices. Two housekeeping operations come up once batches are running: stopping one, and seeing which ones exist.

*Step 1: cancel a batch.* Pass the context, the batch ID and an `anthropic.MessageBatchCancelParams{}` value to `Cancel`. The params struct is required even though it holds nothing here.

```go
canceled, err := client.Messages.Batches.Cancel(ctx, batch.ID, anthropic.MessageBatchCancelParams{})
if err != nil {
    log.Fatal(err)
}
fmt.Println(canceled.ProcessingStatus) // "canceling"
```

Two values come back: the batch object and an error. After a successful call, the `ProcessingStatus` on that returned batch is `"canceling"`.

*Step 2: list batches.* `ListAutoPaging` gives you an auto-paging iterator. Set `Limit` on `anthropic.MessageBatchListParams` by wrapping the number in `anthropic.Int`, advance with `Next()`, and read each batch with `Current()`.

```go
iter := client.Messages.Batches.ListAutoPaging(ctx, anthropic.MessageBatchListParams{Limit: anthropic.Int(20)})
for iter.Next() {
    fmt.Println(iter.Current().ID)
}
if err := iter.Err(); err != nil {
    log.Fatal(err)
}
```

*Step 3: check errors in the right place.* The two calls report failure differently. `Cancel` hands you `err` directly, so test it on the next line. `ListAutoPaging` has a single return value, the iterator, so a listing failure is read from `iter.Err()` once the loop has stopped.